Thirteen skills come with one Claude marketplace plugin, and its listing states that each of them asks the user first whenever credits would be spent or something would be published. Their range runs from converting an idea, spreadsheet or Claude Design into a working app to shipping root-cause fixes live. In between are a workspace security review, answers in plain language drawn from an app's live database, trackers for research and hiring, launch pages, and a CRM populated with lookalike customers. The plugin that carries these skills is Lovable, on claude.com.